The DrugBank plugin for Claude supports target diligence, one of the uses named in its marketplace listing. For a chosen target, it shows every drug that hits that target, along with each drug's action type and phase. It also surfaces safety liabilities, such as adverse effects and interactions. The data comes from DrugBank's Biopharma OS, and an active Biopharma OS account is required.